**A handler that reads only the first tool call can miss the rest**

Imagine a request to the Claude Messages API that offers both a `calculator` tool and a `database_query` tool. With default settings, the response might ask for both, placing two `tool_use` blocks (requests to run a tool) in its `content` array. Code that stops after the first block leaves the second call unanswered. Go through all of the blocks, run each tool, and send back a `user` message that has a `tool_result` for each one. Calling more than one tool in the same response is known as parallel tool use.